**Stream connections preview one thread each**

A stream connection in Claude Managed Agents (beta) delivers event deltas, the live text previews, solely for the thread it is reading. For the session-level stream, `GET /v1/sessions/{session_id}/events/stream`, that thread is the primary one. Previews from child threads are never cross-posted there. Seeing a subagent's words as the model produces them requires opening the subagent's own thread stream with `event_deltas[]` set on that connection.